Estimated spend for a locksmith trade-school's practice chatbot keeps running higher than the real bill. The estimator multiplies every reported token by a price, including tokens from `claude-sonnet-5-5` attempts that were refused before writing a word.

Reported does not always mean billed under server-side fallback, the Claude API beta feature (header `server-side-fallback-2026-07-01`) that retries a refused request on another model. A declined attempt lists its tokens in `usage.iterations` whether or not you pay for it. To decide, the estimator needs the refusal's category, which sits in `trigger.category` on the `fallback` block that comes after the declined attempt. An attempt that declined before any output is billed only in the billed categories, so the estimator should check that value first. An attempt that declined partway through its output is billed.